Tomás, who owns a print shop, asks how far back Claude will look at his books before working out anything about taxes. In the `tax-prep` skill of Anthropic's small-business plugin, Step 1 answers this by running the `month-end-prep` skill over the periods that the tax work depends on.

The range follows the mode. In `quarterly` mode, it is year-to-date through the last completed quarter. In `1099` mode, it is the full tax year. Step 1 takes those periods in and puts three things out: reconciled YTD net income, reconciled vendor and contractor payment detail, and a list of anything still unresolved. Step 2, which runs `tax-season-organizer`, uses only these reconciled figures, so Tomás's estimate or 1099-NEC list rests on what Step 1 produced.